A freelance developer once restricted Claude Code to writing inside her project folders and now wants the restriction gone. She deleted the line from one settings file, but Claude's writes to other folders are still refused in the session she has open.

The restriction is `permissions.blockWritesOutsideWorkingDirectories`, which blocks writes outside the session's working directories in every permission mode. Turning it off takes two steps: remove it from every settings file that sets it, then restart Claude Code. She should look for the setting in her other settings files and restart once it is gone from all of them.

The refusal text may not have told her about the restart. Before v2.1.347, both forms of the message ended with `remove that setting`. From that version they go on to say `and restart Claude Code`.